**`ant` CLI: minimum version for Claude API 2026-10-21?** Half our team installs through Homebrew, and the rest grab release downloads.

Version 2.0.0. It is the first release of Anthropic's `ant` command-line tool to use Claude API version `2026-10-21`. Neither half of your team needs new install instructions, because the Homebrew command and the release downloads stay the same as before. The install method that does change is `go install`, where the path needs `/v2` added. Alongside the upgrade, update your scripts for the breaking changes in `2026-10-21` that affect them and for the code changes the new CLI version needs, then test before releasing.